An agency bills its clients for each competitor-analysis report. Its developer adds up what every helper agent spent and gets a total that disagrees with the figure for the whole job. The reports come from multiagent sessions in Claude Managed Agents (beta), where a coordinator delegates to subagents and each runs in its own thread with optional `usage` figures.

The mismatch is expected. Per-thread `usage.list_cost` figures do not sum to the session total, for two reasons: the session figure additionally includes session running time, and each figure is rounded independently. The session-level `usage.list_cost` is authoritative, so that is the number to use for the invoice. Thread figures can still show which helper consumed the most, but a reconciliation check that demands the sum equal the total should be removed.